Priya maintains a Kotlin service at a logistics firm and followed the Model Context Protocol (MCP) "Build an MCP server" weather tutorial in Kotlin. Her server connected to one client without trouble, but a colleague's newer client would not connect to it at all. She suspected a bug in her own code.

A protocol version mismatch can explain this. The Kotlin weather server uses MCP protocol version 2025-11-25, which is the version supported by the latest stable release of the MCP Kotlin SDK. A client that also supports 2025-11-25 can connect to the server. A client that supports only protocol version 2026-07-28 cannot.

Priya's next step is to find out which protocol versions her colleague's client supports. If 2025-11-25 is among them, the version is not what blocks the connection. If the client speaks only 2026-07-28, it cannot connect to this Kotlin server.